**Q: Does the employment-legal worker-classification skill look for exceptions to a test, or just apply the general rule?**

It looks for them. While researching the classification tests for a proposed engagement, Claude is instructed by the worker-classification skill in Anthropic's employment-legal plugin to identify any carve-outs or exceptions that may apply. The examples the skill names are B2B, meaning a business-to-business contracting relationship, along with professional services, construction and referral-agency exceptions.

Those four are offered as examples, not as a complete list. The skill leaves the content of any carve-out to current research for the applicable jurisdiction.